Domain entries limit where a Claude Tag Bundle credential can take effect. A credential is a secret that Claude Tag adds to Claude's matching requests, and it doesn't apply to requests that domain entries don't cover. The Claude Tag API, which is in beta and available only to Claude Enterprise organizations, still accepts the hosts of such requests in `allowed_hosts`. In an environment that Anthropic hosts, the uncovered requests include those sent to GitHub and those made by Claude's fetch tool.